Failures that arrive without an HTTP response still need a readable message. In the Node/TypeScript guide of Anthropic's mcp-builder skill, written for MCP projects already depending on v1 of `@modelcontextprotocol/sdk`, a response-less Axios error with `error.code === "ECONNABORTED"` becomes "Error: Request timed out. Please try again." Everything else left over is reported as unexpected, using `error.message` for an `Error` and `String(error)` otherwise. Both paths sit at the end of `handleApiError`, whose final line is:

```typescript
return `Error: Unexpected error occurred: ${error instanceof Error ? error.message : String(error)}`;
```